# Claude Tag in Slack: three changes from October 5, 2026

Claude Tag is Claude working in Slack, where people mention it in channels and threads and admins configure what it may reach. The release notes for Claude Code 2.1.290 (October 5, 2026) reported one change for people in threads and two for those who configure it.

**Fast mode per thread.** Mentioning Claude with `!fast` switches that thread to fast mode and moves it to Opus if needed. While fast mode is on, replies show (fast), so everyone in the thread can see the state. To switch back, send the `off` form:

```text
@Claude !fast
@Claude !fast off
```

**Narrower custom connections.** An access bundle can hold custom connections, each with an allow rule. The release added an optional Path prefixes field to the form for creating one. With prefixes filled in, the allow rule can cover only those paths instead of the whole host.

**Channel instructions counted in characters.** The limit on channel instructions changed to 8,192 characters, where it had been measured in bytes. The purpose was to give non-English text the same room as English text. A character count was also added beside the Save button on the Configure page, so the person who edits a channel's instructions can see how much of the allowance is used before saving.